**How many Claude API clients should a Java program create?**

One. Consider a message consumer that calls Claude for every item it takes from a queue. If it constructs a client per item, each request gets separate pools and nothing is shared. Sharing a connection pool and thread pools between requests is the more efficient arrangement, and in the Anthropic Java SDK those pools belong to the client. The consumer should therefore build a single `AnthropicClient` before it starts and use it for every item.